A small monitoring script for Claude Managed Agents (beta) might answer two questions: which sessions exist, and what one particular session's status and usage are. The Python SDK has a method for each. The overview comes from `list` under `client.beta.sessions`. The detail comes from `retrieve`, which is given a `session_id` and returns an object with `status` and `usage` fields.

```python
def report(session_id):
    session = client.beta.sessions.retrieve(session_id=session_id)
    print("status:", session.status)
    print("usage:", session.usage)

overview = client.beta.sessions.list()
report("sesn_011CZxAbc123Def456")
```